A platform engineer wants his own code to step in when certain events occur during an agent's run. He also wants his log viewer, which reads the agent's messages, to show that activity. So far he has scattered print statements through his code.

The Python Agent SDK handles this with two options on `ClaudeAgentOptions`. The `hooks` option configures hooks, which intercept events. Its type is `dict[HookEvent, list[HookMatcher]] | None`, a mapping from each event to a list of matchers, and its default is `None`. The separate `include_hook_events` option defaults to `False`. Setting it to `True` adds hook lifecycle events to the message stream as `HookEventMessage` objects.

```python
options = ClaudeAgentOptions(
    hooks=my_hooks,  # dict[HookEvent, list[HookMatcher]]
    include_hook_events=True,
)

async for message in query(prompt="Tidy the build scripts", options=options):
    print(message)
```

The loop belongs inside an `async def` function.